Meeting the high security standards required of a large enterprise was one concern when Korean home shopping operator Lotte Homeshopping implemented its Claude-based service. According to Oh Ju-young of the company, quoted in Anthropic's case study, features such as two-factor authentication and message filtering came built in and by default, which Oh Ju-young said set the platform apart from other AI services and let the company meet those standards. The platform in question is Sendbird, a messaging platform.